**`The API said:` in the Claude Code debug log**

`The API said:` followed by the API's reason closes the debug log line that Claude Code writes when the API refuses a Model Context Protocol (MCP) tool's input schema. That reason tells the server's maintainer what was rejected, and the fix belongs in the tool's schema on the server. The server should also validate incoming arguments. Claude Code removes some or all of a refused schema before resending the request, and Claude's calls might not match the schema the server declared.